At a catering company, Lena builds a Model Context Protocol (MCP) tool for booking events. Her rules are conditional: a delivery order needs an address, while a pickup does not. So far she has spelled these rules out in the tool's description text, and she has pasted the same address definition into several places.

MCP proposal SEP-2106 (created 2026-01-06, status Final) lets her express this in `inputSchema`, the schema for a tool's arguments. Alongside the still-required `type: "object"`, it enables composition keywords (`anyOf`, `oneOf`, `allOf`, `not`), conditional schemas (`if`/`then`/`else`), reference schemas (`$ref`, `$defs`), and any other valid JSON Schema 2020-12 keywords.

Lena can write the delivery rule with `if`/`then`/`else`, define the address once under `$defs`, and point to it with `$ref`. Since SEP-2106 is a historical record, the current MCP specification and changelog remain the authority on requirements.